**Three SILENCE markers from one missing row**

Three of the nine SILENCE markers in Translation A, notes left where the migration rulebook gave no answer, came from the same gap: nothing said what to do with Decimal, numpy scalars or pathlib when porting toml 0.10.2's encoder to TypeScript. The suggested fix was one scope row that settles each type explicitly, in one of two ways. The type is dropped while a shim class is kept, or it becomes a typed extension point. That no-analog-types row is Amendment 9 of the run1-toml difference report in Anthropic's code-migration-kit-with-claude-code repository.